Reliance is presumed under fraud-on-the-market, per *Basic Inc. v. Levinson*, 485 U.S. 224 (1988), in a six-element baseline from Anthropic's litigation-legal plugin. The rest are material misrepresentation or omission (omissions need a duty to disclose), scienter meaning intent to deceive, manipulate or defraud or at least recklessness, a connection with buying or selling a security, economic loss, and loss causation. Resting on *Dura Pharmaceuticals, Inc. v. Broudo*, 544 U.S. 336 (2005) and *Stoneridge Inv. Partners v. Scientific-Atlanta*, 552 U.S. 148 (2008), this non-controlling list is the claim-chart skill's template for §10(b) / Rule 10b-5 securities fraud.